A total or consensus row in a pitch deck table is marked off by a separator line above it, its own distinct background shading and bold text. At the top of the same table, the header row is shaded in the template's brand color and carries bold text that is white or otherwise contrasting. These row styles are part of the table structure guidelines in the pitch-deck skill, which ships in the Pitch Agent plugin of Anthropic's financial-services repository.